**Keeping a plugin's component files inside its directory**

A Claude Code plugin that declares `./../shared.md` is repaired by bringing `shared.md` into the plugin directory and declaring it with a relative path that starts with `./`. An outward-leading symlink needs different treatment: whether it is the path itself or a parent folder inside the plugin, put a copy of what it points to in its place. If you merely installed the plugin, send the message to its author instead. These steps address the error "path escapes plugin directory".